**`ListAccountUsage` and `ListAccountCost`**

`ListAccountUsage` and `ListAccountCost` are the IAM actions that authorize the Usage and Cost Analytics API on Claude Platform on AWS. Each maps to a single route:

| Action | Route |
| --- | --- |
| `ListAccountUsage` | `GET /v1/organizations/analytics/usage` |
| `ListAccountCost` | `GET /v1/organizations/analytics/cost` |

The two actions are account-scoped. Specifying a workspace ARN on them has no effect, so write the statement with `Resource: "*"`.